A computer-vision student is sending a patch to Anthropic's Python SDK. She wants to refuse unsupported picture formats and oversized inputs before any request leaves the machine, and she wonders whether reviewers will welcome the extra checks.

They probably won't. The `CLAUDE.md` contributor guide in anthropics/anthropic-sdk-python lists "Validating what the API validates" as a common mistake. It says to let the server reject media types and lengths, so her format and size checks should come out.

The guide leaves room for one case: a cap that the client needs for its own safety. Such a cap has to be configurable, and the guide's example is `AgentToolContext.max_image_base64_bytes`. For a cap of this kind, `None` is the only off-switch. If the student keeps a limit for client safety, she exposes it as a setting and disables it only when the value is `None`.